**The batch tool's effect on conversation flow**

The batch tool pattern, in which Claude calls one developer-defined tool with a list of other tool calls, produces a cleaner conversation. According to the Claude Academy course "Claude with Google Cloud's Vertex AI", the flow becomes one request from the user, one response from Claude containing the batch tool call, and one follow-up with all the results. This reduces latency and makes the application more efficient. The course acknowledges that the pattern is a workaround while describing it as effective.